# Test plan: tool-calling behavior of a workspace assistant

**System under test.** An assistant on `claude-sonnet-5-6` that uses the MCP connector, a beta Messages API feature for reaching remote Model Context Protocol (MCP) servers. A single request may connect to multiple servers, so the assistant attaches a Jira server and a Notion server together.

**Rule being checked.** The model calls an MCP tool when the request maps to the capability described for that tool. The mapping may be stated or merely implied. General knowledge questions about a connected service are answered without a tool.

| Case | User message | Expected behavior of `claude-sonnet-5-6` | Reason |
| --- | --- | --- | --- |
| 1 | "search Jira for open bugs" | Tool call | Explicit match |
| 2 | "what's blocking the release?" | Tool call | Implicit match, given the Jira server |
| 3 | "what's in my Projects database?" | Tool call | Maps to the Notion server's tool |
| 4 | "how do Notion databases work?" | Direct answer | General knowledge |

**Reading the results.** Case 4 passes when no tool runs. Testers should not report it as a connection fault, since attaching a Notion server does not cause tool calls for such questions. Case 2 passes on a tool call even though the message omits the word Jira.

**If the balance feels wrong.** How readily the model reaches for MCP tools can be steered through the system prompt. When the team wants more or fewer tool calls, edit the system prompt and rerun all four cases.

**Later addition.** The connector can receive images from MCP tools, such as charts and screenshots. If a server with a charting tool joins the assistant, add a case that requests a chart.